The "reset" button in Ingrid's agent console does nothing. It is supposed to undo a setting changed earlier with `applyFlagSettings()`, the TypeScript Agent SDK's `Query` method for changing a running session's settings, and it does so by sending the key as `undefined`.

JSON serialization drops `undefined`, so that call has no effect. A key is cleared by passing `null`.

```typescript
await q.applyFlagSettings({ hooks: null });
await q.applyFlagSettings({ model: null });
```

Most cleared keys fall back first to a value that the `settings` option of `query()` set at startup, then to lower-precedence sources. A cleared `model` behaves differently: it resets to Claude Code's default model, even when a settings file sets `model`. The keys `effortLevel`, `agent` and `ultracode` also reset session state instead of falling back.

The method is TypeScript-only and available only in streaming input mode.